When an alert lands in a team's Slack monitoring channel, whether a bot posted it or a person typed it, or when someone asks for help there, Claude can investigate in the thread of whatever raised the matter. Most of this work, though, happens in incident channels. In either place Claude triages, presents findings in a form a human can check, and applies a fix where one is possible. The claude-tag-oncall plugin provides this through its `incident-investigate` skill.